Before adding Claude to his robotics club's repository, Tomás wants to tell the other maintainers exactly what the integration could change and what it could only look at. He starts guessing from feature descriptions, then realizes he needs the real list.

What he is installing is the Claude GitHub App, the app shared by Claude features that integrate with GitHub, including the Claude Code GitHub Action. Installing it grants 15 permissions at two access levels.

Read and write access covers nine of them: Actions, Checks, Contents, Discussions, Issues, Pull requests, Repository creation, Repository hooks, and Workflows.

Read-only access covers the other six: Administration, Dependabot alerts, Members, Merge queues, Metadata, and Statuses.

Tomás can report that the app can change repository files and workflows but can only read administration and membership information. The set can change later, and GitHub asks the owner to approve any new permission.